A systems administrator is asked to set up a machine on which colleagues can experiment with an AI model that browses the web. He has supported chat tools before and asks whether this calls for anything different. The README of Anthropic's browser-use-demo quickstart says that it does: browser automation poses unique risks distinct from standard API features or chat interfaces, and these risks are heightened when the tool interacts with the internet. It suggests precautions, each with a reason. Running the browser in an isolated virtual machine or container with minimal privileges helps prevent direct system attacks or accidents. Keeping sensitive data, such as account login information, away from the model helps prevent information theft. An allowlist of domains, meaning a list of permitted sites, is worth considering to reduce exposure to malicious content.